**An Admin API key will not remove a service account from a workspace**

Holding an Admin API key is not enough to call `DELETE /v1/organizations/service_accounts/{service_account_id}/workspaces/{workspace_id}` in the Claude API's beta organization API, because that kind of key is refused. The credential that works is an OAuth access token with the `org:admin` scope. Running `ant auth login --scope org:admin` yields one, and a workload identity federation rule is the other way to get it. The endpoint with this requirement is called Remove Workspace From Service Account.